**Now that system messages can go mid-chat, where does my search tool's output belong?**

*Refactoring an agent on the Claude Messages API. With mid-conversation system messages available, do tool results and fetched docs move there, and can I drop my prompt-injection precautions?*

Neither changes. Outside data, meaning tool output, retrieved documents and web pages, stays in `tool_result` blocks, the blocks in a `user` turn that answer a `tool_use` call. A mid-conversation system message is an appended `role: "system"` entry, and its content counts as operator instructions, so external text moved into it would acquire operator-level authority.

Use the system message for instructions you wrote yourself; it may follow the `user` turn that holds the tool results. Anthropic's guidance on mitigating jailbreaks and prompt injections continues to apply in full.